**Q: Earnings season. Does Anthropic have an agent template for it?**

It does, and the template is named Earnings reviewer. The agent reads transcripts and filings, updates models, and flags thesis-relevant changes, meaning changes that bear on the investment thesis. Earnings reviewer is one of five templates in the research and client coverage group of Anthropic's ten pre-built finance agent reference architectures. Like the others, it packages the skills, tools, and data connections for its workflow, and firms can customize it to their modeling standards, data sources, and review steps. According to Anthropic's guide for the financial industry, analysts approve its outputs before anything moves downstream.